`voyage-context-4` and `voyage-multimodal-3.5` are two Voyage AI embedding models with specific uses. The first, `voyage-context-4`, is the model for chunk-level and document-level retrieval, meaning searches over pieces of documents and over whole documents. The second, `voyage-multimodal-3.5`, embeds text, images, and video. Both belong to Voyage AI by MongoDB, a third-party embeddings provider that Claude developers can use because Anthropic does not have its own embedding model.